A bootcamp student has cloned a workshop project, sees more than one agent folder, and isn't sure which file she is supposed to change. The project is StockPilot, in `agent-decomposition/` of Anthropic's cwc-workshops repository.

`agents/before/` holds the original agent, built on the raw Messages API with a 402-line prompt. It is read-only and serves as the baseline. Her working copy is `agents/starter/`, and its `agent.py` is the Claude Managed Agents (CMA) config that she edits. `agents/cma.py` holds shared CMA helpers, namely deploy and run_session. After each edit to `agents/starter/agent.py`, she pushes the config to Claude Managed Agents with this command, which takes about 15 seconds for an update:

```bash
uv run deploy starter
```